A recipe-app team replays every logged add-on change to compute what Claude has installed for Slack. Its computed list no longer matches what admins see.

Replaying Claude Tag Activity Feed events works only when the lists are whole. On `ccr_agent_proxy_profile_updated`, `plugin_ids_added` and `plugin_ids_removed` each list up to 100 plugins, and `plugin_ids_incomplete` tells how far to trust them. It is `true` when plugins might be left out, as when a list was cut at 100, an entry removed from the Bundle wasn't a valid plugin ID, or the organization uses a customer-managed encryption key or couldn't be checked for one. In that last case both lists can be empty. An event with no `plugin_ids_incomplete` value doesn't name the changed plugins.

On `true` or no value, the team should reread the Bundle's plugin list through the Claude Tag API, a beta for Claude Enterprise organizations.